The Anthropic SDK is installed inside a virtual environment in the support-desk runbook of anthropics/single-agent-loop-kit. The runbook gives three commands, run from the example folder:

```bash
python3 -m venv .venv
source .venv/bin/activate
pip install anthropic
```

Its stated reason for the virtual environment is that a bare `pip install` is refused by Homebrew's Python and by most recent Linux system Pythons.